Late on a Thursday, a brand manager at a cosmetics company is asked by her director how two regional campaigns compare on a measure that none of her charts show. Her choices are to queue a request with a technical colleague or to export the numbers and reconcile them herself. That gap is what the Supermetrics Claude connector was built to close. Mikael Thuneberg, founder and co-CEO of Supermetrics, put the problem this way in Anthropic's case study: "Dashboards are fixed: they answer the questions their designer anticipated, and nothing else." Supermetrics customers had plenty of dashboards, yet any unplanned question meant waiting or manual work. With the connector, she can put the unplanned question to Claude and receive an answer pulled live from her platforms.